**On-call runbook: the verifier met a key hash it has never seen**

Use this runbook when a custom verifier of the Access Transparency transparency log (beta) reports an unknown `key_hash`. A checkpoint is the signed statement of the log's current contents, and `key_hash` is the 4-byte selector that links one of its signature lines to a key. The runbook assumes that the verifier holds its key set locally.

1. **Refresh the keys.** Read `GET /v1/compliance/transparency_log/keys` on the Compliance API again. An unknown `key_hash` is the trigger for this re-read in any verifier that stores keys. A verifier that downloads the key set on every run has already done it.
2. **Work out what changed.** In a rotation, the new key takes over from some checkpoint on and signs in place of the key it replaces. In an addition, a second key signs beside the current one. A planned rotation shows its new key in `log_keys` before the first signature. An added key shows up there after it has started signing.
3. **Find the active signer.** Within each algorithm, the first entry in `log_keys` signs new checkpoints, and the others follow from newest to oldest. ECDSA entries come ahead of other algorithms, and the array always has at least one entry.
4. **Check legitimacy.** Look the key up in Anthropic's published key fingerprints. A key missing from that table is not legitimate, whatever the endpoint returns.
5. **Leave aside what does not apply.** Pass over a signature line whose key hash the verifier still does not hold, and one that names a different origin (the log's identifying string). Skip keys whose `algorithm` the verifier does not support. Extra lines after the root hash that the verifier does not understand are ignored too, although the signature covers them.